**`/api/chat` and serverless duration caps**

`/api/chat` is the route in the Chat SDK × Managed Agents quickstart that receives a chat message and holds its response open for the whole research turn, minutes at a time. Serverless platforms often limit synchronous functions to seconds. Before relying on such a platform, a deployer should confirm that it permits long streaming responses. The alternative is to move the turn into a queue.